**The recheck-config skill (Redocly plugin for Claude)**

`recheck-config` is one of the skills in the Redocly plugin, which is listed in the Claude marketplace. It is used when creating or tuning the `recheck` block and the `recheck/*` presets in a project's `redocly.yaml` file. The skill covers choosing presets, setting severities from measured counts, adding exceptions, adopting a baseline and validating.